**Q: Rolling out Claude Desktop on third-party (3P). Does every user need a Claude account?**

That depends on how you deploy it. There are four cases:

- **Your own cloud provider or gateway**, configured from MDM, a local file, or a bootstrap server: users need no Claude account.
- **Enterprise Admin Console**: users sign in with a Claude account, which is how they receive their settings.
- **Claude API**: users can sign in with Claude Console.
- **Claude for Government**: users sign in with a Claude for Government account.

For example, a company that pushes its gateway configuration through MDM can skip Claude accounts, while one that manages settings in the Enterprise Admin Console needs users to sign in with one.